**If I swap Claude Haiku 4.5 for Claude Haiku 5.5 and leave my prompts alone, will the same requests get cached?**

Probably more of them will, if your prompts are small. Prompt caching skips any prompt shorter than the model's minimum cacheable length, and the two models have different minimums: 4,096 tokens for Claude Haiku 4.5 and 512 tokens for Claude Haiku 5.5. A 1,500-token prompt falls under the first threshold and clears the second.

The higher minimum showed up clearly when Anthropic ran 79 scripted tasks as Claude Managed Agents sessions on October 7, 2026. Claude Haiku 4.5 left 80% of its requests uncached, and every one of those had a prompt of about 4,100 tokens or fewer.